`outcome_evaluation_start_id` links a `span.outcome_evaluation_end` event to its start event in Claude Managed Agents (beta), while `outcome_id` links it to the outcome, the rubric-graded goal. The start ID is an empty string if the session was interrupted before any `outcome_evaluation_start` fired. The end event also has a `usage` object with four token counts, shown in this excerpt:

```json
{
  "type": "span.outcome_evaluation_end",
  "outcome_evaluation_start_id": "sevt_01def...",
  "outcome_id": "outc_01a...",
  "usage": {
    "input_tokens": 2400,
    "output_tokens": 350,
    "cache_creation_input_tokens": 0,
    "cache_read_input_tokens": 1800
  }
}
```